Priya writes blog posts for an online furniture shop and has added a search plugin to Claude. She isn't sure which of her questions it is meant to handle. Is it only for ranking checks, or can she ask for an outline plan for a new article, or whether chatbots mention her brand? The seo-pop skill, part of the Seo Pop plugin in the Claude marketplace, is described as for use when the user asks about a website's SEO or AI search presence. Its description names site audits, keywords, backlinks, competitors, Google rankings, content briefs, and brand mentions in ChatGPT, Gemini and Perplexity. A request from Priya for a content brief on dining tables, or a question about her shop's mentions in Perplexity, falls within what the seo-pop skill is meant for.